Users say the hosted agent is sometimes slow, and Fatima, who is on call for it, is about to add print statements with timestamps around every step of the server code.

There is a shorter route. The Claude Cookbook recipe "Hosting your agent" explains that the Claude Agent SDK emits OpenTelemetry spans, which are trace records, for every turn and tool call. Fatima only has to point them at her collector with two environment variables, and the recipe's Python `server.py` needs no code changes:

```bash
OTEL_EXPORTER_OTLP_ENDPOINT=http://your-collector:4317
OTEL_SERVICE_NAME=research-agent
```

The first gives the collector's address, which she replaces with her own, and the second names the service. Where they go depends on the tier: `docker-compose.yml` for Docker, `modal_app.py` for Modal, or the Deployment for Kubernetes.